**The budget stop, step by step**

The budget stop in a Claude Managed Agents (beta) session with async tools differs from other stops because the server ends some scripts itself. A message that the API accepted just before the cap waits at least until you raise or remove the budget. When a script's call needs your answer, the idle event has `requires_action`. Once you answer, that script either continues or is ended by the server. `budget_reached` follows when no script is open any longer.